An internal tool that shows how an organization's security controls currently measure up needs one HTTP call per organization on Claude Platform. With five organizations to report on, the tool makes five `GET` requests, each with a different `organization_id`, and each answer comes back complete, without pagination. The Compliance API calls these results Security posture and serves them at `/v1/compliance/organizations/{organization_id}/security_posture`.